**To keep my agent cheap, shouldn't I just pick the Claude model with the lowest per-token price from day one?**

The recommended order runs the other way. For most agent workloads, begin with Claude Opus 5.6. After that, experiment with cheaper options: lower the effort level, or move to a lower-cost model, namely Claude Sonnet 5.6 or Claude Haiku 5.5.

Judge the options by cost per completed task. Claude Sonnet 5.6 lists at $2 USD input and $10 USD output per million tokens, against $4 and $20 for Claude Opus 5.6, but the comparison to make is what each setup costs you to finish a task.